A data engineer stores hourly Claude usage in a warehouse, writing each hour once and never touching it again. During a spot check, she fetches the 09:00 hour a second time and finds more tokens than she saved.

This follows from how the Claude for Government Analytics API (beta) counts. A request to Claude is counted when it ends, but in the hour it started. A request that begins at 09:58 UTC and finishes after 10:00 belongs to the 09:00 hour, and it is added only once it is over. An hour's figures can therefore still rise after they have been read.

She changes the job to fetch recent hours again with `time_bucket_width=1h`, which requires `ending_at`, and to overwrite the stored rows with the newer values.